**Decision Guide: How a Cody User Could Pick a Claude 3 Model**

Developers using Cody, Sourcegraph's AI coding assistant, had been able to select Claude as the underlying large language model since Cody's first release. The choice widened in 2024, when Sourcegraph opened Claude 3 Haiku, Sonnet and Opus to developers on every Cody plan. These questions reflect the options as Anthropic's Sourcegraph case study described them at the time.

**Which features did the choice touch?** The Claude 3 family was integral to chat, where developers ask about their entire codebase, and to custom commands, where they have Cody perform a particular task such as refactoring code or generating documentation.

**Did the work call for the strongest coding ability or a long context?** Claude 3 Opus was the match. The case study called it Anthropic's most powerful model, cited its industry-leading coding abilities and long-context recall accuracy, and said that Pro and Enterprise users could take advantage of it.

**Were rapid responses critical?** Claude 3 Haiku, described as Anthropic's fastest model, was offered for those cases.

**Was the aim to have Cody generate code changes?** That capability was still ahead. Sourcegraph software engineer Philipp Spiess said that no earlier model had offered the latency, or response time, required to make code edits. He expected that users would soon be able to generate code changes reliably, especially with Claude 3 Haiku, and said that Sourcegraph was prototyping features for this use case.

**What did other users choose?** In the month following the launch, Sourcegraph saw roughly 55 percent of Cody Pro users switch their default model to the new Claude 3 models.